**Q: My `TOOLS.md` for Binder Gauntlet is filled in. What happens next, and should I expect to wait for days?**

No, a first run takes about an hour on one GPU, according to the guide for Anthropic's `binder-gauntlet` skill. With `TOOLS.md` done (the file that tells Claude how to call each tool on your machine), three steps are left in the quickstart:

1. Start Claude Code in the working folder, `~/binder-run`, paste the guide's setup check, and fix anything it reports.
2. Paste the guide's design brief, which starts the design run.
3. Open `report.md`, `designs.csv` and `dossier.md` to review the results.

The guide also explains what good results look like and what you should check by hand.